# Worked example: one analysis in Claude Science with auto-review on

Dana uses Claude Science, which adds plugins and interactive viewers to Claude. She has turned on auto-review and works at claude.ai on her computer.

**The analysis.** Dana attaches a data file to a chat and asks for a comparison of two sample groups. Claude writes and runs code, and she explores the results in the viewers.

**The automatic check.** Because the analysis involved running code, auto-review begins when Claude finishes. It checks the answer, figures, and files against the code and output that produced them. Claude would then try to fix serious mistakes, possibly rerunning code. A line beneath the answer reports the review's progress and, later, how it ended.

**An interruption.** Dana sends a follow-up message while the review is still running, so Claude doesn't fix what that review finds. She selects **Fix all** on the latest review's line to have the findings fixed. Both the review and the fix count toward her usage, which is why auto-review draws usage down faster, usage credits included.

**Credits.** Later the chat moves from her plan's included usage to usage credits. Auto-review keeps running, and a notice appears above the message box. Dana selects **Turn off auto-review**, which disables it for all her chats and stops an automatic review running in the chat she has open.

**Verifying by hand.** For the next result, Dana asks Claude how a number was made and uses the Reviewer in the activity panel to check claims and figures against the code and its output. Claude can make mistakes, so she checks the result herself before relying on it.